Being a Claude Enterprise organization is required for the Claude Tag API beta, but it doesn't guarantee that code can add or update credentials in a Claude Tag Bundle. An organization that stores its data outside the US can do neither through the API, so a pipeline that rotates secrets with update requests isn't available to it. Such an organization is one of the organizations with restricted changes.